Moviegoers in one city complain that a showtimes assistant keeps landing on listings for a different region. The cinema chain's site guesses location from the connection, and the developer wonders whether Anthropic's servers are the ones connecting.

They aren't. The Claude API's browser use tool is a client toolset: the application runs every call against its own browser automation, and nothing runs on Anthropic's side. The sites Claude visits therefore see the network identity of the executor, the developer's code that drives the browser. The place to look is the machine hosting that executor.

The path back to Anthropic is equally specific. Page content reaches the Claude API only as the tool results the application returns, such as the text of a `get_page_text` result or the image from a `screenshot` call.